**Q: What baselines belong in an evaluation of a Claude advisor or orchestrator setup?**

Include two, both measured on your own workload: the same model at lower effort, and the next model down running alone.

The bar for a multimodel pairing on Claude Platform is the single model's whole curve of score against spend, meaning its results across effort levels rather than one point. Build the pairing only if it beats that curve.

Anthropic's internal agentic-coding benchmark shows why. Claude Opus 5.5 at `high` with a Claude Fable 5.1 advisor gained 1.7 points over Opus 5.5 alone at the same effort, at the edge of run-to-run noise, for about 2.1 times the cost. That result landed about on Opus 5.5's own effort curve.